Handing over a list of comments and a list of category names, then receiving one parsed verdict for all of them, is the workflow of Anthropic's Python batch moderation example for the Claude API. Both lists are written into one prompt, named `assessment_prompt`, and just one request is made regardless of how many comments the batch holds. Claude's JSON reply is parsed and given back to the caller:

```python
text_block = next(block for block in response.content if block.type == "text")
assessment = json.loads(text_block.text)
return assessment
```

These lines close the function defined as `def batch_moderate_messages(messages, unsafe_categories)`.